At a tutoring marketplace, a developer has to let tutors link their calendars, and logins must keep working after access expires. She also wants no passwords or keys written directly into the code.

Anthropic's article "How to integrate APIs seamlessly," published October 27, 2025, says Claude Code, its agentic terminal tool, handles three kinds of complex authentication without hardcoded credentials: OAuth2, JWT validation and API key rotation. It offers an example prompt for each:

- "Build OAuth2 flow for Google Calendar with automatic token refresh"
- "Create rotating API key system for Twilio with monitoring"
- "Implement JWT validation for microservices"

The first matches her task. The article adds that Claude Code can suggest implementations that use environment variables and integration patterns matching the team's existing secret management approach.